**Can my plan's monthly API credits cover extra Claude Code time?**

*My Ultra plan comes with monthly API credits. I was planning to burn those in Claude Code once I reach my weekly limit. That works, right?*

No. The monthly API credits included with the Max and Ultra plans can't be used in Claude Code or in the Claude apps. They also can't be applied to usage credits, the feature that keeps Claude going after you reach a plan limit.

When your weekly limit arrives on Ultra, you have three ways forward in Claude Code: enable usage credits, switch to a Claude Console account and purchase API usage credits, or wait until your usage limits reset.